**Do I need connections set up before Claude Tag can recap a channel?**

*I assumed our admin had to add some connections to the Slack channel before Claude Tag could summarize anything. We haven't done that yet, so are recaps off the table?*

Recaps are available to you already. The catch-up use case in Claude Tag needs no connections at all, because it works purely from Slack history. As long as Claude is in the channel, you can paste a prompt like this one and get a summary:

```text
@Claude what got decided in this thread, and what's still open?
```

Scheduled morning rollups belong to the same use case, so they also run on Slack history alone. There is no reason to wait for an admin to add a connection before asking for either kind of recap.